"Audit-ready AI for every finance and accounting process, from close to cash" is the tagline of one finance product offered through the Claude Marketplace. The marketplace entry that uses this line classes the product as an agentic finance and accounting platform and notes that Claude powers it. That product is BlackLine Systems.